The office manager of an architecture studio wants expense requests to arrive in Zoom Team Chat with a short note, the amount and requester in neat rows, a photo of the receipt, and approve and reject buttons. The freelancer building the bot needs to know whether one chatbot message can hold all of that.

Zoom Chatbot API messages are card-like JSON structures called message cards, and a card's `content.body` is an array of blocks. The team-chat skill in the partner-built Zoom plugin for Claude lists four block types for that array:

- `message` blocks for text
- `fields` blocks for key/value rows
- `actions` blocks for buttons
- `attachments` blocks for images or links

The freelancer puts the note in a `message` block, the amount and requester in a `fields` block, the receipt photo in an `attachments` block, and the two buttons in an `actions` block.